Hannah edits a gardening newsletter and keeps its style guide and past issues in a Claude project. Today she wants Claude to look at a rival newsletter's layout as a one-time example. Her habit has been to add such files to the project's permanent documents and try to remember to remove them afterwards.

There is a simpler route: upload the file during the conversation. In a Claude project, a file uploaded in a chat stays separate from the project knowledge, the collection of documents that Claude uses across all chats in that project. Hannah attaches the rival newsletter in her current chat and asks her question there. This is the way to share context or examples without cluttering the knowledge base. If she later decides the file should inform every chat in the project, she would need to add it to the project knowledge.